After her company goes private, a general counsel switches off the tools for public-company work. She has forgotten that her list of escalation contacts still names securities counsel.

The `/corporate-legal:customize` skill, from the corporate-legal plugin in Anthropic's claude-for-legal repository, anticipates this sort of mismatch. A guardrail directs Claude to flag the tension whenever a change would leave the practice profile internally inconsistent. The skill gives two examples. One matches her situation: the Public Company module is off while "SEC counsel" appears in the escalation chain. The other is an aggressive risk posture combined with a $25K materiality threshold. In cases like these, Claude's instruction is to point out that the two settings conflict.